**People in my messaging app often fire off two or three texts before the bot answers. Will the Claude API reject several `user` messages in a row?**

No, that is valid input. The Claude API allows consecutive messages with the same role in the `messages` array and combines them into a single turn. You don't need to insert filler `assistant` messages between them or join the strings yourself. In TypeScript with `@anthropic-ai/sdk`:

```typescript
const messages: Anthropic.MessageParam[] = [
  { role: "user", content: "Any dinner ideas?" },
  { role: "user", content: "I have rice and eggs." },
  { role: "user", content: "And about 20 minutes." },
];
```

These three entries become one user turn. The array still has to begin with a `user` message.